Several data engineers on managed Windows laptops do their work in a Linux distribution under WSL, and they report that Claude Desktop won't start coding sessions there. The device administrator is puzzled, because he never configured anything about WSL.

In third-party (3P) deployments, the relevant key is `disableWslSessions`, added in Claude Desktop v4.23118.0 (2026-11-05). It blocks Code sessions inside WSL, and it can be set only in an MDM profile, the profile delivered by device management. Leaving it unset doesn't permit WSL: on managed devices those sessions stay blocked. Only a machine-wide `false` allows them. To let the engineers work in WSL, he sets `disableWslSessions` to `false` machine-wide through the MDM profile.